**Why did I have to write down a fingerprint before deleting our tunnel's auto-generated CA? What do I do with it?**

It is your proof that the replacement happened. On a Claude Enterprise MCP tunnel whose certificate authority (CA) was created by the setup component, you print the fingerprint again after serving the new certificate and compare the two.

Identical values mean that the CA didn't change. Revoke nothing, recheck the procedure's conditions (on Helm, for instance, that `setup.skip` isn't `true`), and start again at the **Delete the stored CA** step.

Different values mean that you have a new CA, but hold the tool-call test a little longer. On Helm, wait until no old pod is left. On Docker Compose, wait until each added host has the new server certificate. The old fingerprint later tells an Owner which CA to revoke.